# Timeline: brand-style from first setup to later changes

The brand-style skill belongs to Anthropic's Small Business plugin (GitHub repository anthropics/knowledge-work-plugins). It records an owner's brand look and output preferences, which all of the plugin's pages and documents then follow automatically. It always defines the same five steps (show current settings, capture the brand, preview, ask about output delivery, save with approval), but some of them drop away depending on what is stored.

**First setup.** The skill runs inside the onboarding skill, `smb-onboard`. Claude is told to read the `## Business context` block of the business profile first. On a first run nothing is stored there yet, so it skips straight to capturing the brand.

**During capture.** Branding is supposed to cost one pasted link or one spoken sentence. Claude is never to ask for hex codes, color pickers or file uploads. An owner can always answer "Skip," which selects the clean house default.

**After the preview.** The owner picks among six delivery formats: visual artifacts (styled pages viewed in place, and the default), Word docs as DOCX downloads, Markdown as .md downloads, Notion pages, Canva Docs, or "best for the skill," in which each skill chooses what fits its job. Saving follows once the owner approves.

**Any later visit.** From then on the skill stands alone. If Brand colors, Logo or Output preference exist in the block, Claude plays them back in plain words before anything else, so that an owner updating one thing does not re-answer the rest. When that owner wants only different colors and already has an output preference stored, the delivery question is left out.